**What trimming a prompt buys under two kinds of wait**

Trimming a Claude API prompt means giving the model less input to read, and its payoff depends on which wait matters. For a first-token wait, where the concern is how soon the response begins, trimming works as a latency lever, because uncached input tokens add to time to first token. For a whole-task wait, writing output usually takes most of the time, so the shorter prompt mostly lowers cost instead of duration.